**I rebuilt only `tunnel-client` for our forward proxy. Do both image variables change, and is a tag enough?**

Point the deployment at each image that you built, which here means one variable. For a Claude Enterprise MCP tunnel on Docker Compose, the change goes in `.env`, and the form is `<repository>@<digest>`, so use the digest:

```bash
TUNNEL_CLIENT_IMAGE=<repository>@<digest>
```

A `tunnel-gateway` image built for the forward proxy would go in `PROXY_IMAGE` in the same form. Sign in to your registry on each host that runs the stack, not only on the first. Also check which release your build is based on: if it differs from the release that you verified for this install, build the image again on the verified one.